**Deciding what capabilities an agent needs**

To work out what an agent should be able to do, Anthropic suggests thinking in terms of a cycle: the agent gathers context, takes action, verifies its work, and then repeats. An example email agent, built in the Claude Agent SDK, serves as Anthropic's illustration of the cycle in its article of September 29, 2025. The pattern comes from the way Anthropic says Claude often operates in Claude Code.